**Retrospective: the week we nearly read the wrong Claude guide**

*What we set out to do.* Our code-search tool used a previous Claude version through the Claude API, and we wanted to bring it to a 5.6 model. The Claude Platform documentation keeps a "Migration guides" page for this purpose: a collection of guides for developers who are moving from earlier versions to the latest Claude models.

*What went wrong.* The ticket said "read the 5.6 guide", and two engineers interpreted that differently. One opened the "Claude Opus 5.6 migration guide" and the other opened the "Claude Sonnet 5.6 migration guide". Neither had made a mistake in searching, because these are two distinct documents, one per model. The real gap was that we had not yet chosen between Claude Opus 5.6 and Claude Sonnet 5.6.

*How we resolved it.* We treated the choice of model as a performance question and took it to the Models overview, which is where Claude models are compared on performance. After picking Claude Sonnet 5.6, we rewrote the ticket with the full title of its guide. Questions that needed detailed specifications of the Claude API went to the API overview. One engineer also read through the Claude Platform release notes, since API updates relevant to a migration are recorded there.

*What we changed.* Upgrade tickets now state the model family along with the version number, and they list the Models overview, the API overview and the release notes next to the kind of question that each one answers.